Ingrid creates a workspace for a new translation project and copies over a request that works in her older workspace. In the new one it fails immediately with HTTP 400, and she starts hunting for typos in the prompt.

The prompt is not the cause. The Claude API's Messages API (`POST /v1/messages`) has returned `inference_geo_required` in `error.details.error_code`. This happens when two things are true at once: the request sets no `inference_geo`, and its workspace has no default inference geo that the request can use.

Changing either condition resolves the error. Ingrid can set `inference_geo` on the request itself, which means editing her code. Or she can set the workspace's default, so that requests without the parameter have a value to use.